**Design note: provisioning workspace rate limits across several organizations**

This job applies planned workspace limits in multiple Claude Console organizations through the Rate Limits API, part of the Admin API. It excludes Claude Platform on AWS, which doesn't offer setting workspace rate limits.

**Discovery.** A rate limit group is a set of limits covering certain models or a category such as batch. Its `rlt_...` ID varies by organization, so the job resolves IDs separately in each one and shares no hardcoded value. Either the `id` from the organization endpoint or the `rate_limit_id` from the workspace list is valid. The job uses the workspace list with inherited values, because it also reveals groups the workspace has no override for yet and returns the groups whose limits can be set. In the Python SDK:

```python
import anthropic

client = anthropic.Anthropic()

for entry in client.organization.workspaces.rate_limits.list(
    "wrkspc_01JwQvzr7rXLA5AGx3HKfFUJ",
    include_inherited=True,
):
    print(entry.group.type, entry.models)
    for limit in entry.limits:
        print(limit.type, limit.value, limit.source.type)
```

The loop pulls additional pages on its own. It yields an entry for each group that applies to the workspace and has an organization-level value, whether or not anything is overridden. A model group is included when at least one of its models is accessible to the workspace.

**Writes.** Each group gets its own `POST /v1/organizations/workspaces/{workspace_id}/rate_limits/{rate_limit_id}`, which sets or clears that workspace's overrides for the group.

**Verification.** The job confirms results from the `POST` response, since a list issued immediately afterward might not show the change. It also allows about an hour for enforcement to catch up, during which the earlier values still govern the workspace's traffic.